Setting `eager_input_streaming: true` on a Claude API tool changes when input arrives and whether it is validated, and it leaves the event types alone. The first fragment of tool input shows up immediately, and the fragments are longer. The order of events on the stream stays the same as without the flag:

```
content_block_start -> input_json_delta × N -> content_block_stop
```

On Claude Opus 5.6 and Claude Sonnet 5.6, adding `strict: true` keeps the check in place, and the input can then arrive all at once at the end.